A credit union's developer reports how many employees reach the document drive through Claude, split by individual and managed sign-in. Both figures sag in November, and a manager suggests retraining staff.

A known undercount could explain the dip. On November 20, 2026, Anthropic warned that the Get Connector Usage endpoint of the Claude Enterprise Analytics API could leave some users out of `individual_auth_distinct_user_count` and `managed_auth_distinct_user_count`. The affected users were in chats that the new session rule for Chat and Cowork unified had reached. Other counts from the connector, skill and plugin usage endpoints could be higher or lower.

A fix was reported live on November 23, 2026. For most organizations, it included most of those users in data for November 19, 2026 (UTC) and later, without recounting earlier days. The developer should pull those days again.